**Keys in query strings or request bodies aren't swapped**

A service that wants its key in the URL or the body can't receive it from the egress gateway of self-hosted Claude Managed Agents, because the gateway puts a credential's real value only into request headers. Out of the box, that means just `Authorization`. For a service that reads a different header, list that header alongside `Authorization` in `egress.swap_header_names`. On the Compose stack, put the list in `.env` as `CMA_EGRESS__SWAP_HEADER_NAMES`.